`multi_file_format=zip` on the Compliance API's Download Code Artifact Content endpoint does not guarantee an archive for an Artifact that is neither a Claude Doc nor a Claude Sheet. When the Artifact's latest version has more than one file, the response is a ZIP archive of those files with an index named `files.json`. Otherwise the version can still arrive as a single file. To tell which one you received, check whether the file name in the `Content-Disposition` response header ends in `.zip`.

```
GET /v1/compliance/apps/code/artifacts/{artifact_id}/content?multi_file_format=zip
```